**Which requests carry an upstream's `headers:`**

An upstream's `headers:` map, set in the Claude apps gateway's `gateway.yaml` with Claude Code v2.1.277 or later on every replica, is attached to `/v1/messages` requests on any provider, streaming or not. It's also attached to `/v1/messages/count_tokens` when the provider is anything other than `bedrock`. After failover, when a request moves from one upstream to the next in the list, the request carries only the `headers:` of the upstream that now receives it.